**Q: I'm new to this. What does a log need to contain before the privilege-log-review skill starts judging the entries?**

Step 1 of the privilege-log-review skill, in Anthropic's claude-for-legal litigation-legal plugin, is a format check for six fields. The log needs the date, the author, all recipients (TO, CC and BCC), and the document type. It also needs the privilege claimed, which is attorney-client (A/C), work product (WP) or both. The last field is a description that gives enough to assess the claim without revealing privileged content. Any missing fields are flagged for completion before the substantive review, the entry-by-entry assessment of whether each privilege claim holds, begins.